**Checking an Opus version for advisor support on Anthropic-managed Google Cloud**

Six Opus versions qualify on Claude Models on Google Cloud (Anthropic managed): three from the 4 series (Claude Opus 4.6, Claude Opus 4.7, Claude Opus 4.8) and three from the 5 series (Claude Opus 5, Claude Opus 5.5, Claude Opus 5.6). What they qualify for is the advisor tool, the Messages API beta feature through which a faster executor model gets mid-generation advice from a higher-intelligence advisor model.